"After it runs a search, can it go on to open the pages it found?" Daniel, a data journalist, puts that question to the newsroom developer who maintains their background-research agent, a Managed Agents agent on Amazon Bedrock.

The developer reads the agent through the `anthropic_beta_bedrock_agent` data source of the Anthropic Terraform provider, currently in public beta, and turns to `tools.agent_toolset_20260401.configs.web_fetch.url_sources.server_tool_results`. This read-only attribute states which of two tools, web_search and web_fetch, have results that contribute URLs that may be fetched.

For the newsroom's agent the value is null. Null appears when `server_tool_results` is not set, and in that case both tools are allowed. The developer tells Daniel that URLs in web_search results may be fetched, and so may URLs in the results of web_fetch itself.